How can an agent repeat a job on a timetable when you don't want to operate scheduling software or trigger anything by hand? On a server running self-hosted Claude Managed Agents, the server itself can keep the timetable and begin each run in a new session. The mechanism for this is the scheduled deployment. Organizations that don't yet have the self-hosted product ask their Anthropic account team for access first.